Naming `acme/web` in an update isn't enough to put it on a Claude Tag Bundle. The repository has to live in a connected GitHub organization, and it has to be reachable there. Reachability is set by the installation of Claude's GitHub App in that organization, since the App is Claude's route to repositories. Check the installation before adding a repository through the beta Claude Tag API, which is offered to Claude Enterprise organizations only.